**Who must act before a customer's bucket can be set on a profile**

Two parties other than the platform have work to finish first. The end customer demonstrates that the Google Cloud project holding the resource is theirs. Anthropic gives its approval of the end customer. A platform that tries earlier to put the customer's key or bucket on their user profile receives a 400 error. These are the preconditions of the beta data controls API, used for customer-held resources in Enterprise Frontier Safeguards (EFS, also beta) on Claude Models on Google Cloud (Google managed).